With an empty console project open at a weekend hackathon, a C# developer wants to hand Claude a telescope manual and ask about it. The first hurdle is knowing what goes at the top of the file.

Uploading through the Files API and then using the file in a message draws on four namespaces from the Anthropic C# SDK, plus the standard .NET ones:

```csharp
using System;
using System.Collections.Generic;
using System.IO;
using Anthropic;
using Anthropic.Core;
using Anthropic.Models.Files;
using Anthropic.Models.Messages;

AnthropicClient client = new();
```

The Files API types live in `Anthropic.Models.Files`. The last line creates the client, after which `client.Files.Upload` sends the manual and `client.Messages.Create` asks the question with the returned file ID. No beta header is involved, because the Files API is out of beta; SDK 12.41.0 or later is required.